**I'm writing my first Claude Code plugin and have the files in a folder on my machine. Is installing it the only way to try it out?**

No. As a plugin author testing a copy on disk, you can start Claude Code from your shell with the `--plugin-dir` flag. That loads the plugin for one session instead of installing it. The flag is given when you launch Claude Code, so it belongs on the shell command line and isn't something you type inside a running session. Since it applies to a single session, pass `--plugin-dir` again each time you start Claude Code and want to test your on-disk copy.